**Lab: reading the migration log in two terminals**

The goal is to learn whether an old release of self-hosted Claude Managed Agents accepts a database that a newer release migrated on Kubernetes. The lab assumes that the dispatchers, sandbox pods and servers are already stopped.

**Terminal A.** If `$server` isn't set yet, capture the server Deployment's name and print it. Seeing nothing means you should confirm that `kubectl` targets the right cluster.

```bash
server=$(kubectl -n cma-server get deployment -l anthropic.com/role=server -o jsonpath='{.items[*].metadata.name}')
echo "$server"
```

**Terminal B.** Change to the top directory of the old archive and deploy its server chart.

```bash
helm upgrade cma-server kubernetes/server/chart --namespace cma-server -f cma-server-values.yaml --wait
```

With autoscaling, this command leaves stopped servers stopped, and a separate two-step procedure for autoscaled servers starts them.

**Terminal A, while Helm waits.**

```bash
kubectl -n cma-server logs job/$server-migrate
```

**Interpret what you see.**

1. `binary:` is followed by the new release's number. This is the wrong log, so rerun the `kubectl logs` command.
2. `binary:` is followed by the old release's number. This is the log to read.
3. The log is gone. A failed migration's log disappears, so repeat the `helm upgrade` in Terminal B and read it during the wait.
4. The log contains `cannot downgrade`. Let Helm run until it fails, skip the remaining redeploy steps, and restore a database backup.

When Helm succeeds, continue in Terminal B with the sandbox charts.